**Q: My plan for spotting channel-level overrides in Claude Tag is simple: a non-null value belongs to the channel, and null means inherited. Good enough?**

Not as a general rule; use `sources` instead. The Get Slack Channel endpoint in the Claude API beta, GET `/v1/organizations/claude_tag/slack_channels/{id}`, returns `sources` with or without `include_inherited=true`, and it names the settings level each value comes from. Your null test fits the default response, where `settings` holds only what the channel stores. With `include_inherited=true`, `settings` holds what applies in the channel, inherited values included, so a non-null value may come from a level above. A caller tells a channel's own value from an inherited one by its source, not by whether it is null.